Users of a trip-planning chat app stare at a blank bubble while Claude Sonnet 5.6 works out a complicated itinerary. The developer streams the response and expected a running account of the reasoning to fill the wait, but it shows up only once the reasoning is over.

That timing is how the model behaves. The Claude Messages API can stream thinking summaries, the readable digests of Claude's reasoning requested with `"display": "summarized"` in the `thinking` parameter. On Claude Opus 5.6 and Claude Sonnet 5.6, though, the summary is delivered after the reasoning has finished.

For something to show during the wait, the developer should use thinking titles, the feature meant for displaying a short status line while Claude is thinking. The summary still has a use afterward, for travelers who want to see why an itinerary was chosen.